Full Protocol Mode is option 2 of the clinical-trial-protocol skill in the anthropics/healthcare GitHub repository. It covers Steps 0-5, from initializing the intervention to generating the final protocol file. The skill tells Claude to check first for existing waypoints, its saved progress files. If they exist, Claude resumes from the last completed step; if none exist, it starts from Step 0. All steps are then executed sequentially until the workflow is complete.